Sofia has a two-page pull request checklist and several other long task guides she would like Claude Code to know. She holds back from adding them because she spends most days debugging, and she fears all that text would crowd out the code she needs Claude to read.

Claude Code skills are built for this. A skill stores task instructions in a `SKILL.md` file with a name and description at the top. Initially, Claude loads just that name and description, so skills do not fill up the context window, the space holding what Claude has loaded for the conversation. While Sofia is chasing a bug, her PR review checklist stays out of context. It loads at the moment she actually asks for a review.